A status board at a bike-share operator has turned red because one credential passed its end date overnight. Yet dispatchers are still asking Claude about dock availability without trouble, and the developer wonders whether the alarm is real.

The lapsed item is the setup token of their Claude Enterprise MCP tunnel, which the setup component uses to manage the tunnel's certificate authorities (CAs). A running install doesn't need that token, so its expiry doesn't break requests. An Owner is meant to revoke it after setup anyway.

Three other expiries do cause requests to fail: the connect token, the server certificate, and the CA. With certificates created by the setup component, their lifetimes are 90, 180, or 365 days for the connect token, 90 days for the server certificate, and 5 years for the CA. The board should go red for those three.